A trivia game for an airline's seat-back screens has been discontinued, and the workspace that held its Claude setup is no longer needed. The release engineer looks for a delete verb in the tooling and comes up empty.

The Admin API retires a workspace with `archive`. In the Python SDK the method is `client.beta.organization.workspaces.archive`, and in the `ant` CLI the command is `ant beta:organization:workspaces archive`. Both act on the REST resource `/v1/organizations/workspaces`.

Listing first confirms which workspace is the right one:

```bash
ant beta:organization:workspaces list
```

The SDK has five workspace methods in all: `create`, `retrieve`, `list`, `update` and `archive`. The CLI lists four commands, `create`, `list`, `update` and `archive`. SDK support begins with releases from August 26, 2026. The default client and the CLI read their credential from `ANTHROPIC_API_KEY` or `ANTHROPIC_AUTH_TOKEN`, and use the API key when both are set.